Before letting an assistant record developments on her cases, a senior litigator asks whether it might overwrite the description she keeps for each matter.

The `matter-update` skill in the litigation-legal plugin of anthropics/claude-for-legal names four files that Claude loads, all under `~/.claude/plugins/config/claude-for-legal/litigation-legal/`, and gives each a role:

- `matters/_log.yaml`, where Claude finds the matter's row.
- `matters/[slug]/history.md`, the file to which the new entry is appended.
- `matters/[slug]/matter.md`, which is for reference only; the skill says "don't rewrite".
- `CLAUDE.md`, read for risk calibration if risk is being re-assessed.

Here `[slug]` stands for the matter's identifier. Her `matter.md` is therefore read and left as it is, while the new event goes into `history.md` and field changes go into the log row.